**`headersHelper` working directory in Claude Code**

`headersHelper` is a setting on a Model Context Protocol (MCP) server in Claude Code. It names a shell command that generates request headers at connection time. Claude Code chooses that command's working directory from the configuration that declares the server, and any relative path in the command resolves against the chosen directory. When Claude runs `cd` in Bash, the helper's directory stays where it was. The `/cd` command does move it, but only for servers that run from the session's primary working directory.